`compliance_api_accessed` activities record calls made to the Compliance API, but they don't cover every call. Some requests leave nothing in the Activity Feed, and that group includes requests that succeed. A stretch of time with none of these activities therefore cannot be taken as proof that nobody queried compliance data during it.